**Q: Am I right that WisdomAI can run fully on-premises with Claude? And if so, what crosses the firewall?**

Yes, on the word of its Claude marketplace listing. The listing says WisdomAI works across data platforms, sources and deployment environments, and it includes fully on-premises deployment for regulated data that cannot leave the customer's environment. On what crosses the boundary, the listing states: "The harness, the context, and query execution stay behind your firewall; only the answer crosses." Three things therefore remain inside the customer's firewall: the WisdomAI harness (the runtime layer that applies access and definitions), the context, and the execution of queries. The answer is the one thing that passes through.